**Q: I came across a plugin called Pursuit in the Claude marketplace. What is it, and who is it for?**

Pursuit is a plugin listed in the Claude marketplace on claude.com under the tagline "Find & Win Public Sector Opportunities Early". It is aimed at sellers and go-to-market (GTM) teams that sell to the public sector. Pursuit says that it helps these sellers generate more pipeline, meaning prospective deals, by surfacing verifiable buying intent 6-18 months before a government solicitation exists. It also says that it routes those opportunities into its users' workflows. The listing has an "Add to Claude" link and names 24 tools, including search-entities and run-research.